**The gap in a loop that only answers allowed tools**

A client for Claude Managed Agents (beta) tracks dynamic workflow runs and returns results for allowed custom tool calls, and nothing more. It works until some tool call stops to ask for confirmation. No branch matches that call, so it stays paused indefinitely. Two configurations lead there: a call governed by `always_ask`, and one governed by `auto` where no determination was reached.